**My pipeline requests an inclusion proof the instant an Access Transparency event lands, and treats 404 as "tampering". It fires now and then. Is that a real signal?**

For a brand-new event, a `404` can be nothing more than timing. In the beta transparency log, `GET /inclusion` proves that an event sits at its position under a checkpoint, the signed statement committing to the log's contents. The proof becomes available only after a checkpoint covering that position is published, which normally happens very shortly after the event appears. Ask earlier and you get `404`.

Change the pipeline to wait briefly and retry. Until inclusion verifies, don't treat the event as committed: its `transparency_log_leaf_index` field is a pointer to a position, not a proof.